Pruning by projected cost sets a cell (one Claude model tier at one effort level) aside during the model × effort cost search, the eval-driven hunt for a cheaper configuration. The projection multiplies the tier's token prices by a measured token profile taken at the candidate's own effort level, and it is never built from priors alone. Setting a cell aside is provisional: if the projections recalibrate, the cell is re-admitted. For that reason pruning is described as calibrated deferral rather than deletion.